**SDK picks up `ANTHROPIC_WORKSPACE_ID`. Does `ant` do the same?**

*Our federation rule is enabled for all workspaces. The SDK job is fine with the variable, so I figured the CLI job could reuse that environment as is.*

The two clients differ here. Unlike the Anthropic SDK, the `ant` CLI passes `ANTHROPIC_WORKSPACE_ID` into the Workload Identity Federation token exchange only through a federation profile. The `--workspace-id` flag won't help either, since it never reaches the exchange.

For a rule that is enabled for all workspaces, or for more than one, give the CLI a federation profile that sets `workspace_id`. Then set `ANTHROPIC_PROFILE` to that profile's name in the job's environment.